Running `ant auth login --profile admin --admin` signs an organization admin in with the `org:admin` scope in the `ant` CLI for the Claude API, and the resulting token can make changes across the organization. One area of organization work doesn't go through this sign-in, though, and you have to sign in another way for it. That area is organization webhooks.